Knowing what action to take is not enough for an AI agent working in finance. It must also understand which regulatory frameworks apply to each decision and how to record what it did so that different audit requirements are met. The reason is that a single transaction might fall under multiple regulators: the SEC, the FDIC, state banking authorities, and international bodies when a payment crosses borders. Anthropic makes this point in its October 30, 2025 article "Building AI agents for financial services."